**Why one idle session outlived the others**

Lena runs IT for an architecture firm. She turned on cleanup of remote coding sessions with a 30-day period, and most vanished after 37 idle days. One on a server that is rarely switched on stayed.

Claude Desktop on third-party (3P), with `codeSessionRetentionIncludeSshAndWsl` set to `true` (version 18.19841.0 or later), normally deletes SSH and WSL Code sessions after the `codeSessionRetentionDays` period plus 7 days. Several things delay that. In an SSH session, a background command or scheduled task that the app knows of does, and so does a message waiting to be sent. A Claude Code process that the app can't end, because the host isn't connected or the session is in WSL, also delays it.

The delay usually lasts until the period plus 37 days, 67 idle days for Lena. Then the app deletes the session anyway.